A self-storage chain has decided to split its Claude support chatbot by topic, since reservations, gate access problems, billing and many other tasks vary so widely. What the developer lacks is a picture of how the parts connect and where the instructions for each topic live.

The structure is a decision tree. It routes customer queries through an intent classifier, a step that identifies the purpose of the initial query, and then on to specialized conversations. Every specialized conversation comes with its own set of tools and its own system prompts. In the chain's design, the gate access conversation holds the prompts and tools for locked-out tenants, while the billing conversation holds those for invoices.

This method requires an additional call to Claude, which can increase latency.